**Turning a Python function into a tool Claude can call**

A developer who wants Claude to look up free meeting rooms through an MCP server writes that job as a Python function. The function gets a name, inputs with type hints such as `hour: int`, and a docstring saying what it does. With the MCP Python SDK, the line placed directly above the function definition to make it a tool is the decorator `@mcp.tool()`.

```python
@mcp.tool()
async def find_available_rooms(
    day: date, hour: int, people: int = 1
) -> dict[str, Any]:
    """Find rooms that are available for one hour and seat enough people."""
    ...
```